Organization settings > Plugins & skills is where skills (specialized knowledge and workflows for Claude) are enabled on Claude Team and Enterprise plans. On its "Policy" tab, both Cloud code execution and file creation and Skills must be enabled. Team plans have the feature enabled by default at the organization level. On Enterprise plans, owners must check that both settings are on. For organizations with HIPAA readiness or other regulated configurations, skills are off by default, and an admin can enable them.